A developer at an online tutoring company is adding video features to an app built on the Zoom Meeting SDK. She wants to steer a student's camera remotely, arrange the grid of faces, and control her own webcam, and she needs to know which of these will work outside Windows.

The Windows Meeting SDK guide `video-advanced.md`, part of the partner-built Zoom plugin in the anthropics/knowledge-work-plugins repository, says that `IMeetingVideoController` provides three "Level 3" sub-helpers for advanced video operations:

- `IMeetingCameraHelper` gives remote PTZ (Pan-Tilt-Zoom) camera control and is cross-platform.
- `ISetVideoOrderHelper` batch-sets the video order in gallery view and is Windows-only.
- `ICameraController` controls the local camera device and is Windows-only.

By the guide's listing, only her first feature, steering the remote camera, has a cross-platform helper. The gallery arrangement and the local webcam control rely on helpers that are limited to Windows.